**`The provided model identifier is invalid`**

`The provided model identifier is invalid` is a 400 error that Claude Code shows when Amazon Bedrock doesn't recognize the model ID in your region. The rejected ID appears in parentheses at the start of the message:

```text
API Error (us.anthropic.claude-sonnet-4-6): 400 The provided model identifier is invalid. Try /model to switch to us.anthropic.claude-sonnet-4-5-20250929-v1:0.
```

In this example, the unrecognized ID is `us.anthropic.claude-sonnet-4-6`.